Hiroshi is defining a typed record in his service for the reply he gets when he asks the Claude API for a customer's Verification Portal link. He would rather not guess at field names from a single test call.

The Create Action URL endpoint (`POST /v1/user_profiles/{user_profile_id}/action_urls`) returns a `UserProfileActionURL` object, which represents a URL to give to the person who takes the requested action. Hiroshi's record needs three string fields:

- `type` is the object type and is always `user_profile_action_url`.
- `expires_at` says when the URL stops working, in RFC 3339 format.
- `url` is the link to hand to the person, and anyone who holds it can open it until `expires_at`.

Because `type` never varies for this object, he can model it as a constant.